A note-saving tool whose text argument lost its second half could be executed without any validation error. In the Claude TypeScript SDK's streaming beta tool runner, a truncated tool input can pass the schema, and versions of `@anthropic-ai/sdk` earlier than 0.121.0 go ahead and run that turn's tools. A cut-off answer that contains only text is different: it needs no protection and comes back as the final message. For turns with a tool call, the defense is to inspect `stop_reason` on each turn and stop on anything except `tool_use` or `pause_turn`.

```typescript
const turn = await messageStream.finalMessage();
console.log(turn.stop_reason); // inspect before the tools run
```